Notes from the AWS setup session fill half a page, and the developer of a wedding-planning assistant isn't sure which value Claude Platform wants in order to find the encryption key he created there.

For a customer-managed encryption key (CMEK) stored in AWS KMS, the identifying value is the key ARN. The Admin API's create call receives it inside `provider_config`, which has two entries for AWS: `type` set to `"aws"` and `kms_arn` set to the ARN. In the Python SDK:

```python
client = anthropic.Anthropic()

external_key = client.organization.external_keys.create(
    display_name="wedding-planner-key",
    geo="us",
    provider_config={"type": "aws", "kms_arn": "<key-arn-from-create-key-step>"},
)
```

He copies the `id` from the response, in the form `ekey_<id>`, for the validate and attach steps. This procedure is for Claude Platform. An organization on Claude Platform on AWS follows that platform's own CMEK setup steps.